**The Tally plugin's tool list**

The Tally plugin for Claude, which is for creating Tally forms with AI, lists 24 tools on its Claude marketplace page. Seven of them have names that refer to forms, workspaces or settings:

- `create_new_form`
- `load_form`
- `list_forms`
- `list_workspaces`
- `publish_form`
- `set_form_title`
- `update_settings`

The marketplace page gives each tool by name only, without a description of its parameters or behavior.